Revoke API Key is a POST endpoint in the Claude API's beta organization API that turns an API key off for good. Revoking a key can't be undone. That permanence separates it from Disable API Key, which turns a key off only until it is enabled again. The key to revoke is identified by the `{api_key_id}` path segment.

```
POST /v1/organizations/api_keys/{api_key_id}/revoke
```